Choosing which active-user timeframe matters most depends on how often a product is used. For tax software or travel booking, which people use less frequently, the metrics-review skill in Anthropic's knowledge-work-plugins repository points to monthly active users (MAU). A project management product, used weekly, is matched to weekly active users (WAU), while messaging and email products, used daily, are matched to daily active users (DAU).